Claude's saved request, the authorization request that your server stores when Claude asks for access to a person's account, is kept through three outcomes of sign-up from a connector (beta):

- An email match that needs a login first: ask for a new login.
- `access_denied` from your sign-in request to `auth.claude.com`: show your login page with a way to cancel.
- Any other failure of that sign-in request: offer to try again.

The request still can't be completed once more than 30 minutes have passed since you saved it.